**Q: We're setting up a core team for our shared agent, and my instinct is to staff it heavily so it can write all the skills itself. Is that what the single-agent-loop-kit recommends?**

It recommends the opposite. The `CONTRIBUTING-skills.md` template in anthropics/single-agent-loop-kit says: "Keep the central team small. Its job is end-to-end quality, not writing every skill." In that template the central agent team looks after the system prompt, the shared end-to-end eval, and the review of new skills, tools and evals. Each skill and its eval are owned by a domain team, with one named person responsible. The kit's README describes the same split, with one small team owning the system prompt and the shared eval.